**Which organizations can write Plugin installation settings by API?**

Whether an organization can write a Plugin's installation setting programmatically depends on what kind of organization it is. A Claude Platform (Claude Console) organization cannot, and neither can any organization with HIPAA readiness enabled. A Claude Enterprise organization without HIPAA readiness enabled can. These rules come from the availability of the Plugins API as a whole, and Set Plugin Installation Setting, the endpoint that performs the write, follows them because it belongs to that API.